**Q: How does Prosper Global protect the communities behind its reports when it uses Claude?**

Nayid Orozco, Prosper Global's AI Solutions and Delivery Manager, named two protections in an interview with Anthropic. The first concerns data. Prosper Global screens and redacts direct identifiers and the most sensitive content before anything goes into Claude. Orozco said inputs and outputs are retained for a default period for abuse detection and are then deleted, and that under the organization's Enterprise commercial terms customer data is never used to train the models. All of this was documented in a formal privacy impact assessment. The second concerns oversight: "we kept a human in every loop that mattered."